A farm-equipment dealer's parts finder keeps some prompt text for an hour and some for five minutes. The developer's spreadsheet prices each stored chunk separately and never matches the reported usage.

When a Claude API request mixes prompt cache lifetimes (TTLs), billing follows three positions, each a token count:

- `A`: the last cache hit, or 0 with no hits. Tokens up to `A` are cache reads.
- `B`: the last 1-hour `cache_control` block after `A`, or equal to `A` if none exists. `(B - A)` tokens are 1-hour writes.
- `C`: the last `cache_control` block. `(C - B)` tokens are 5-minute writes.

With `A` at 6,000, `B` at 9,000 and `C` at 10,500, the charge covers 6,000 reads, 3,000 1-hour writes and 1,500 5-minute writes. One exception affects `A`: a hit on an entry cached for 5 minutes doesn't count if a 1-hour `cache_control` block after it misses.